`with_middleware(first, second)` shows how this Anthropic Python SDK method accepts more than one middleware: each is its own argument. The call returns a copy of the client in which the client's existing middleware comes first and the added middleware comes last. In the snippet, where the three names stand for developer-written middleware functions, `logging_middleware` precedes `first` and `second`. The copy shares the original's HTTP client and is not to be closed.

```python
client = Anthropic(middleware=[logging_middleware])
client_copy = client.with_middleware(first, second)
```